AncestralFire, the genealogy and family history plugin in the Claude marketplace, has a short setup sequence in its listing. The user presses Add, then presses Connect, and then opens a new chat. In that new chat, the listing suggests asking about a grandparent or asking the question "Who's in my family?" to get started.